A sales-prep tool gives Claude two tools through the Claude API: `web_search`, a server tool that Anthropic runs, and a customer lookup, a client tool that the developer's own code runs. One response looks broken. It has `stop_reason: "tool_use"`, a `tool_use` block for the lookup, and a `server_tool_use` block for the search with no result block.

This is expected when Claude calls a server tool and a client tool in the same group of parallel tool calls. The API hands control back to the application before the server tool runs, so the search has not happened yet.

The application runs the customer lookup and returns its output in a `tool_result` block on the next request. It builds no `tool_result` for `web_search`. The API runs the search after it receives the client tool results.